# Before and after: repairing a Claude Fable 5.2 request

A cURL request to the Claude Messages API tries to combine extended thinking with refusal fallbacks, the beta feature that re-runs a declined request on another model. Its beta header and body have two faults.

```
anthropic-beta: server-side-fallback-2026-06-01

{
  "model": "claude-fable-5-2",
  "max_tokens": 16000,
  "thinking": {"type": "enabled", "budget_tokens": 1024},
  "fallbacks": "default",
  "messages": [{"role": "user", "content": "Hello"}]
}
```

The first fault is `budget_tokens`. Claude Fable 5.2 returns a 400 for it, as do Fable 5 and 5.1, Mythos 5, 5.1 and 5.2, Opus 4.7 and later, and Sonnet 5 and later. Opus 4.6 and Sonnet 4.6 mark it as deprecated. Adaptive thinking, `{"type": "adaptive"}`, is the recommended setting on all of these models.

The second fault is a mismatch between the header and the form of `fallbacks`. The scalar value `"default"` needs `server-side-fallback-2026-07-01`. The `2026-06-01` value suits only the array form, which accepts either date. Substituting some other date fails too, since any other `server-side-fallback-*` value draws a 400.

The repaired request uses the newer header and names `claude-opus-4-8` in an array:

```bash
curl https://api.anthropic.com/v1/messages \
  -H "Content-Type: application/json" \
  -H "x-api-key: $ANTHROPIC_API_KEY" \
  -H "anthropic-version: 2026-10-21" \
  -H "anthropic-beta: server-side-fallback-2026-07-01" \
  -d '{
    "model": "claude-fable-5-2",
    "max_tokens": 16000,
    "thinking": {"type": "adaptive"},
    "fallbacks": [{"model": "claude-opus-4-8"}],
    "messages": [{"role": "user", "content": "Hello"}]
  }'
```

With the `2026-07-01` header in place, `"fallbacks": "default"` would also match the header.